**Subscription batching in MCP Events and why it is absent**

Batching, meaning several subscriptions in one `events/poll` or `events/stream` request, is not part of the Model Context Protocol (MCP) Events extension. SEP-3415 (created 2026-10-05, Final) lists four kinds of protocol complexity it avoids by leaving batching out: coalescing heterogeneous `nextPollMs` values, defining result shapes for partial failure, routing errors per entry, and handling duplicate IDs. The proposal regards batching as a matter for the transport.